A spreadsheet-formula helper labels a request "stalled" whenever its reasoning box stays empty for a few seconds. With Claude Sonnet 5.6 and Claude Opus 5.6 the label keeps appearing on hard questions, and then the reasoning text and the formula both arrive normally.

The TypeScript request streams from the Claude API with `thinking: { type: "adaptive", display: "summarized" }`, which asks for a summary of the model's thinking. On these two models a summary is delivered only after its thinking block has finished, so an empty box during the block is expected. The opening of the block is a better cue for a status message, and the summary gets written when it comes:

```typescript
for await (const event of stream) {
  if (event.type === "content_block_start" && event.content_block.type === "thinking") {
    console.log("\n[Thinking...]");
  }
  if (event.type === "content_block_delta" && event.delta.type === "thinking_delta") {
    process.stdout.write(event.delta.thinking);
  }
}
```